**To add one workspace to an existing telemetry destination on the Claude API, I just send the new ID in `workspace_ids` on update and it gets appended, correct?**

No, an update doesn't append. When you update an OpenTelemetry telemetry destination, `workspace_ids` replaces the whole list, so sending only the new ID would drop the others. Send the existing IDs together with the new one. A workspace that stays on the list keeps its entry and its `created_at` time.

The other update cases work like this:

- An empty array empties the list.
- Leaving `workspace_ids` out while the `workspaces` type stays the same leaves the list unchanged.
- Setting `type: "all"`, which covers every workspace of the organization, empties the destination's workspace list.